**JWT-SVID expiry under SPIRE's built-in default**

A JWT-SVID is the signed JWT form of a workload's SPIFFE identity, and it is what a SPIRE workload presents to Anthropic in Workload Identity Federation. SPIRE's built-in default gives each one a lifetime of 5 minutes. At that length, a workload calling the Claude API requires continuous rotation of its token. spiffe-helper is one way to get it: the sidecar writes the JWT-SVID to a file and fetches a new one before the current one expires.